**How do I describe our own MCP servers to the Claude Office add-in, and how does it know which kind of authentication each one uses?**

List them in the `mcp_servers` manifest key, a JSON array of customer-hosted MCP servers that the add-in connects to directly. Each entry has the shape `{url, label, headers?, discover?}`, where the last two fields are optional. The `headers` field picks the authentication: when present it means static auth, and when absent it triggers OAuth discovery. Values in `url` and `headers` can pull in other config keys through templates such as `{{gateway_url}}` and `{{gateway_token}}`. This entry uses static auth and both templates:

```json
{"url":"{{gateway_url}}/deepwiki/mcp","label":"DeepWiki","headers":{"Authorization":"Bearer {{gateway_token}}"}}
```